**Questions and answers: fitting content to an MCP App's placement**

*Where can an MCP App appear in Claude?*
An MCP App, an interactive interface within Claude's conversational flow, can appear inline as a card, inline as a carousel, in a side panel beside the conversation, or full screen. These placements are called display modes. Each suits different content and has constraints of its own, and the side panel isn't available in every organization or conversation.

*Can a carousel show a whole catalog?*
The guideline for an inline carousel, the horizontal row of side-by-side items, is 3-8 items, which keeps it scannable. A result set of forty products should be narrowed to that range.

*How much fits on one carousel card?*
Each card has an image, a title, up to 3 lines of metadata and an optional CTA (call to action). One CTA per card is the limit.

*May a featured item use a larger card?*
Card dimensions should stay consistent within a carousel, and the visual hierarchy should be consistent across cards, so the featured item keeps the same shape as the others.

*Should tapping an item lead through category and detail pages?*
Deep navigation is a pattern to avoid in MCP Apps. That covers drill-ins, breadcrumbs and multiple views.

*What about a long manual or a ten-step setup flow?*
Long-form or static content is better suited for external viewing. Complex multi-step workflows that exceed the display mode's scope should be avoided as well.